**Chronograph GP: what the plugin is and how it is organized**

Chronograph GP is a plugin listed in the Claude marketplace. It is intended for private capital GP teams, where GP stands for general partner, and it provides portfolio monitoring, valuations and analytics. The plugin works against the team's own Chronograph data.

Five kinds of output define its scope:

1. Portfolio-company one-pagers
2. Fund quarterly review packs
3. Markup/markdown briefs
4. TVPI (total value to paid-in capital) attribution
5. Budget-vs-actuals analysis

The plugin includes six agents. Five of them are named after a single kind of output: `chronograph-budget-vs-actuals-variance`, `chronograph-fund-quarterly-review-pack`, `chronograph-markup-markdown-brief`, `chronograph-portfolio-company-one-pager` and `chronograph-tvpi-attribution-by-company`. Reading those names against the numbered list above shows a one-to-one match between the five specialized agents and the five outputs.

The sixth agent, `chronograph-gp-analyst`, has a broader role. The marketplace listing describes it as an "End-to-end GP portfolio and fund analysis orchestrator". Its outputs include portfolio-company one-pagers, quarterly updates for LPs (limited partners), fund quarterly review packs, markup/markdown briefs and TVPI attribution. It therefore spans work at two levels: documents about an individual portfolio company, such as a one-pager, and documents about a whole fund, such as a quarterly review pack.